A user who wants new slides from Claude Cowork to follow the existing board format does not need to describe the template in words. The real deck can serve as the example. Put the previous quarter's .pptx in the folder Cowork works from, then add this wording to the slide-building prompt: "Match last quarter's deck layout."